An IT administrator at an architecture studio wants to see whenever files leave Claude, whether they are sent to outside storage or saved from a conversation. In the Compliance API activity feed (`GET /v1/compliance/activities`), the activity type to watch is `claude_file_exported`.

It is recorded in two cases: a file is exported from Claude to an external storage destination, or a person uses a Claude app to download a file from the sandbox of a chat, either their own chat or one shared with them. Two details affect her counts. Downloading several files at once produces a single activity, so the number of activities is not the number of files. A file downloaded by its file ID is recorded as `claude_file_viewed` instead, so a report that should include those downloads has to read that type too.